**If a part fails the capability check in Claude for Manufacturing, I assume I get the exact reason and not just a pass/fail flag. Is that right?**

Yes. The `customer-inquiry-intake` skill tells Claude to report every violated constraint specifically and never as a general fail like "Does not meet plant capability". The skill's illustration reads: "True position of 0.0005 in on the 4x mounting holes is below this plant's demonstrated capability on 3-axis milling, which is 0.002 in." With a sentence like that, an estimator can act. They may know another machine can hold the requirement, may know the customer will accept a deviation, or may decide this is the reason to decline. A generic fail supports none of those judgments and leaves the estimator to work out which constraint failed.